**Q: Quick one. Can I enable OpenShell auto-approval while creating a sandbox, or is it always a separate settings step?**

You can do it at creation. The NVIDIA OpenShell CLI has a shorthand for it:

```
openshell sandbox create --approval-mode auto
```

As OpenShell's policy advisor guide (v0.1.2) describes it, this command writes the sandbox-scoped `proposal_approval_mode` setting at create time. That setting decides whether policy proposals can be approved without a human reviewer. It is the same setting that `openshell settings set <name> proposal_approval_mode auto` writes at sandbox scope. Because the flag writes the sandbox-scoped value, a gateway-scoped (fleet-wide) value wins if both are set.